# Briefing: Four Helper Interfaces in the Zoom Video SDK for Linux

In the Zoom Video SDK for Linux, features are reached through helper interfaces, each obtained from the SDK object (`video_sdk_obj`) with its own getter. This briefing covers four of the helpers in the Linux guide of the Zoom plugin for Claude.

**Audio.** `getAudioHelper()` returns `IZoomVideoSDKAudioHelper`. Audio is started and stopped with `startAudio()` and `stopAudio()`, and muted with `muteAudio(true)`. Raw data callbacks are requested with `subscribe()`, and the counterpart is spelled `unSubscribe()`, with a capital S.

**Video.** `getVideoHelper()` returns `IZoomVideoSDKVideoHelper`, which provides `startVideo()`, `stopVideo()` and `rotateMyVideo(90)`. Its `getCameraList()` method returns the cameras as an `IVideoSDKVector<IZoomVideoSDKCameraDevice*>*`.

**Sharing.** `getShareHelper()` returns `IZoomVideoSDKShareHelper`. A share begins with either `startShare()` or `startSharingExternalSource(shareSource)` and ends with `stopShare()`. The method `isSharingOut()` returns a bool.

**Chat.** `getChatHelper()` returns `IZoomVideoSDKChatHelper`. A message for everyone goes through `sendChatToAll(...)`, whereas `sendChatToUser(user, ...)` delivers a private message to a single participant.

The snippet below shows each getter with one call from its helper:

```cpp
IZoomVideoSDKAudioHelper* audio = video_sdk_obj->getAudioHelper();
audio->startAudio();

IZoomVideoSDKVideoHelper* video = video_sdk_obj->getVideoHelper();
IVideoSDKVector<IZoomVideoSDKCameraDevice*>* cameras = video->getCameraList();

IZoomVideoSDKShareHelper* share = video_sdk_obj->getShareHelper();
bool isSharing = share->isSharingOut();

IZoomVideoSDKChatHelper* chat = video_sdk_obj->getChatHelper();
chat->sendChatToAll("Hello!");
```